Twice now, Rafael's coding agent has edited generated classes that nobody should touch by hand, despite written guidance. He wants something that actually stops it.

Anthropic's AI-native SDLC playbook points to hooks, which it describes as the deterministic layer sitting behind skills, the advisory written policies Claude is likely but not forced to follow. During implementation most of what Claude does is edit files and run shell commands, so the playbook notes that the build phase is where hooks can end up firing most.

It lists three things a build-phase hook can do:

- Block edits to protected paths, such as generated classes or a frozen package.
- Run the formatter and linter after file edits, so drift never piles up.
- Keep credentials out of the diff.

The first item addresses Rafael's problem directly.